Any answer a professor gave while setting up Anthropic's legal-clinic plugin (claude-for-legal repository) can be changed later. To redo the whole interview, run `/legal-clinic:cold-start-interview --redo`, and to redo a single part, run `/cold-start-interview --redo <section>`. To confirm again which integrations are connected, run `/legal-clinic:cold-start-interview --check-integrations`. For a small fix, editing by hand works, since the clinic's settings are stored as plain text in this file:

```
~/.claude/plugins/config/claude-for-legal/legal-clinic/CLAUDE.md
```